Henrik, a desktop technician at a wholesale distributor, plans to push a policy on Friday that stops Claude-built apps from running on warehouse PCs. Some of those machines haven't updated Claude Desktop in months, and the clerks rely on computer use.

The order of the rollout matters. The device policy (MDM) keys for artifacts installed as apps (beta) need Claude Desktop 6.6395.1 or later on macOS and 6.6395.0 or later on Windows. On Windows, an older version that doesn't know the keys can turn off computer use.

Henrik therefore updates Claude Desktop on every machine first, confirms that the Windows PCs are on 6.6395.0 or later and the office Macs on 6.6395.1 or later, and only then adds the keys. He sets them to DWORD 0 under `HKLM\SOFTWARE\Policies\Claude` on Windows and to false in the `com.anthropic.claudefordesktop` domain on macOS.